`bluesky-disclosure-and-claims-review` is a skill in Bluesky Posts Skills by Automations.app, a plugin available in the Claude marketplace. It reviews drafts of organic posts in four areas: commercial relationships, evidence-backed claims, privacy and editorial transparency. The review takes place before a human publishes, since the plugin itself has no live Bluesky integration and does not post.